When staff leave a logistics company, Hiroshi's offboarding tool removes their user accounts. He wants two conditions met first: the person clicking must be an administrator in his app, and the Zoom access token must carry the permission for the job.

The authorization-patterns reference in the Zoom plugin (partner-built `zoom-plugin`, anthropics/knowledge-work-plugins repository) stacks both checks on one Express route:

```javascript
app.delete('/api/users/:id',
  requireRole(['admin']),
  requireScopes(['user:write:admin']),
  async (req, res) => {
    // Only admins can delete users
    await deleteUser(req.params.id);
    res.json({ success: true });
  }
);
```

`requireRole` is middleware that checks `req.user?.role` from the app's own auth system and answers 403 for other roles. `requireScopes` is middleware that checks the token's OAuth scopes and answers 403 when any are missing. Together they ensure that only admins whose token has `user:write:admin` can delete users. Both are patterns for the developer's backend, not Zoom's internal mechanisms.